eSentire's Atlas platform, which uses Claude for security investigations, ran over 120,000 autonomous investigations across the company's full customer base in 12 months, according to Anthropic's case study on eSentire. Each investigation averaged 44 tool calls. The calls covered querying threat intelligence, correlating signals across SIEM (security information and event management) and endpoint telemetry, analyzing identity activity, reconstructing attacker behavior across process and network data, and connecting findings across workflows.